A supervisor who wants a machine's three OEE (overall equipment effectiveness) components in the morning report reads them from the OEE table, which lists them for every machine. The map of the plant above that table does not open further detail on a click, does not chart how a machine has trended, and does not report live status. That map is the floor view, also called the floor schematic, in the daily-production-report skill of Claude for Manufacturing, an Anthropic plugin.